**Four misconceptions about OpenTelemetry in the Anthropic SDK**

*"Tracing means rewriting my API calls."* It does not. The SDK picks up the tracer provider, the OpenTelemetry object that creates spans, that your application registers. Existing calls like `client.messages.create(...)` remain untouched. What matters is timing, since registration has to come before the first call you want traced.

*"I have to switch spans on."* They start out on. The full set of defaults is spans on, propagation on, `metadata_only` as the content mode, 0.75 MB of content per span, no conversation ID, and the registered tracer provider. The content limit can be changed through `traces.max_content_bytes`.

*"Environment variables always win."* The reverse is true. The SDK reads four variables: `ANTHROPIC_OPEN_TELEMETRY=false` disables spans, `ANTHROPIC_OPEN_TELEMETRY_PROPAGATION=false` stops trace context and baggage headers, `ANTHROPIC_OPEN_TELEMETRY_TRACES_CONTENT_MODE=content` adds prompts and responses, and `ANTHROPIC_OPEN_TELEMETRY_TRACES_MAX_CONTENT_BYTES` sets the content limit. Passing `open_telemetry` to the client overrides them as a whole, including variables for keys that the code does not mention.

*"If my HTTP instrumentation already sends trace headers, I should disable SDK tracing."* That removes more than necessary. Turning off `propagation` stops the SDK's trace context and baggage headers while its spans continue. The option is available in every SDK except C#. Disabling spans suits a different case, where another library already traces the SDK itself, and it can be limited to one client. In Python:

```python
from anthropic import Anthropic

quiet_client = Anthropic(open_telemetry=False)
```